**I assumed Claude Tag stays silent unless somebody tags it. Today it posted in our channel and nobody had mentioned it. Is something broken?**

Not necessarily, because that behavior is part of how Claude Tag works. Tagging Claude in a thread is how most tasks begin, but it isn't the only way. Once Claude is active in a channel, it can also pitch in on its own when it sees a way to help.

If your team wants the quieter behavior you expected, proactivity is a per-channel setting that ranges from only replying when tagged to acting on its own. You can change it by asking Claude in that channel, unless an admin has locked the setting.